**Q: URL for accepting the EFS terms? And any side effects?**

As an Organization Admin, open the Programs page of the Claude Console at https://platform.claude.com/settings/programs and click **Accept terms** on the **Enterprise Frontier Safeguards** card. When the button isn't there, sign in to the Verification Portal at https://portal.anthropic.com, select your organization, and click **Accept terms** in the portal.

One side effect reaches beyond the organization you're signed in to. Accepting the terms for Enterprise Frontier Safeguards (EFS, in beta) turns on the Compliance API, which starts recording activity, for your organization and for any other eligible organization linked to your Verification Portal profile. You can't switch it off yourself in a Claude Console organization that has EFS.